Marta runs communications for a regional credit union. Whenever a colleague asks Claude for a slide deck, they first paste in a long note with the hex codes, the heading font and a description of the buttons. The notes have drifted apart, and nobody knows which one is right.

A design system in Claude replaces those pasted notes. A design system is a company's design decisions, written down once, in a form that both people and software can reuse. In Claude, it teaches Claude the brand. After Marta sets one up and it is shared with her organization, the decks, designs and prototypes her colleagues make with Claude can start from the credit union's colors, type and components. Sharing with the whole organization takes an organization owner. Design systems are in beta on Pro, Max, Ultra, Team and Enterprise plans and aren't offered on Free.